# Code review: reading Claude Sonnet 5.5 responses in an agent loop (Python)

A pull request moves a tool-using agent on the Claude API to Claude Sonnet 5.5 with `thinking: {"type": "between_tools"}`, the model's lowest thinking setting and the replacement for running with thinking off. The handler below works on the response's content blocks as plain Python dictionaries.

```python
def handle(blocks):
    reply = blocks[0]["text"]
    assistant_turn = [b for b in blocks if b["type"] == "text"]
    return reply, assistant_turn
```

**Comment 1: the first block may not be text.** Under `between_tools`, Claude Sonnet 5.5 can open a response with a progress-update `thinking` block, so `blocks[0]["text"]` can break. Switching to adaptive thinking would not fix it. There, too, a `thinking` block can come first, and with the default `display: "omitted"` its `thinking` field is empty. Select blocks by their type.

**Comment 2: the history filter throws away the model's notes.** Claude Sonnet 5.5 writes notes between tool calls. With `between_tools`, a note that exceeds a sentence or two is delivered as a `thinking` block holding a summary. These blocks must be returned unmodified along with everything else in the assistant turn. What the model recovers from a returned block is its complete original note, not merely the summary that the client saw.

The revised handler separates what is displayed from what is sent back:

```python
def handle(blocks):
    reply = "".join(b["text"] for b in blocks if b["type"] == "text")
    assistant_turn = blocks  # send back every block unchanged
    return reply, assistant_turn
```

The reply is now assembled from `text` blocks alone, wherever they fall in the list, and the next request carries the assistant turn intact.